At an organization that has zero data retention for Claude Code, two kinds of pages are off limits to Claude during a Code session: claude.ai and artifact pages. Third-party deployments are not subject to this limit. The feature it governs is Claude Desktop's built-in browser, and the release that introduced the restriction was v6.28899.2, dated 2026-11-19.